A wrapper function for a concert-ticketing team accepts an output style from the user and forwards it to the Anthropic CLI, `ant`. Its author wants to reject typos early and needs the exact set of allowed words.

The global `--format` flag of `ant` takes seven values: `auto`, `json`, `jsonl`, `yaml`, `pretty`, `raw` and `explore`. The default is `auto`, which yields indented JSON; `explore` is an interactive terminal interface.

```sh
case "$style" in
  auto|json|jsonl|yaml|pretty|raw|explore) ant models list --format "$style" ;;
  *) echo "unknown format: $style" >&2 ;;
esac
```

Two details belong in the wrapper's help text. List and retrieve commands run at a terminal with no `--format` open `explore` (so did `stream` before `ant` 2.17.0). Scripts that read lists or streams should choose `jsonl`, since the `yaml` form of those changes in 2.17.0.